**Q: What can I read back from the `anthropic_beta_bedrock_agent` data source?**

This data source in the Anthropic Terraform provider, which retrieves a Managed Agents agent on Amazon Bedrock, exposes sixteen read-only attributes. For identity and labeling there are `id`, `name`, `description`, `metadata` and `resource_arn`. The agent's history is covered by `created_at`, `created_by`, `updated_at` and `archived_at`. Its configuration appears in `model`, `system`, `tools`, `skills`, `mcp_servers` and `multiagent`. Finally, `execution_identity` gives an IAM role that the agent's sessions can take. Several of these, such as `model` and `created_by`, have nested schemas of their own.